Speaker labels from diarization, structured action items and decisions, and policy-safe search across the user's own markdown are among the outputs of one local meeting plugin in the Claude marketplace. Two controls accompany them: each file carries consent provenance, and agents have to respect sensitivity gating. The plugin that lists these features is Minutes Conversation Memory.